**Q: Is there a course on working with AI that goes deeper than a list of prompts? A colleague mentioned something on Claude Academy with four D-words.**

Your colleague means "AI Fluency: Framework and foundations," an open online course on Claude Academy. Its purpose is to teach you to collaborate with AI effectively, efficiently, ethically, and safely. The four D-words are the 4D framework that organizes it: Delegation, Description, Discernment, and Diligence. By the end, you should be able to explain what AI Fluency means, say why it matters for collaborating with AI, and apply those four competencies to your own interactions with AI.